**Request trace: account 812 adds Claude as a login**

This trace follows a user who is already logged in to your product and adds Sign in with Claude, which is in beta. The account number is illustrative.

**Request 1: the form is submitted.** The browser sends a `POST`, never a plain link click. The body holds account ID 812 and a cross-site request forgery (CSRF) token tied to the session. Your server verifies the token and then asks whether 812 is the account logged in to this browser's session. Only a match lets the flow continue. The server saves the session's account ID next to `state`, `nonce` and the code verifier.

**Response 1: the redirect.** The status is 302 or 303. A 307 would send the form's contents on to the next destination. Where your Content Security Policy defines `form-action`, that directive has to list `https://auth.claude.com`.

**Request 2: the callback arrives.** After the usual `state`, `iss` and `error` checks, the server reads the session again.

- Still account 812: exchange the code for an ID token (Step 3) and validate it (Step 4).
- Another account, or a logged-out session: redirect to an error page and leave the code unexchanged.

**Linking (Step 5).** The email lookup is omitted because the account is already known. The server saves the ID token's `sub`, the identifier for this person in your app, on account 812. If some other account has that `sub`, the user sees an error and no link is made.

**Cleanup.** Once the link is made or an error is shown, the server erases the stored account ID, `state`, `nonce` and code verifier so that no one can use them again.